A trucking dispatcher's assistant pulls fuel reports from a vendor whose service is switched off in the middle of a shift. Open conversations already contain slow `fetch_fuel_report` calls, and the developer wants Claude to stop using the tool.

Those calls used async tools on the Claude Messages API, where a `tool_result` with `status: "running"` is followed later by the real result. Deleting such a tool's definition makes later requests return a 400 error, so the definition stays in `tools`. Where mid-conversation tool changes are available (they are in beta), a `tool_removal` block withdraws the custom tool. On a model without them, the application answers each further call with a `failed` result that says the tool is no longer available:

```json
{
  "type": "tool_result",
  "tool_use_id": "toolu_07",
  "content": "fetch_fuel_report is no longer available.",
  "status": "failed"
}
```

A `failed` result needs non-empty text `content` and can't also carry `is_error`.